**Switching models when the conversation is too long**

After a full day of refactoring a mobile game, Yusuf has a very long Claude Code conversation. He wants to finish the remaining small edits on a different model, but that model has a smaller context window, the amount of conversation a model can hold at once. He is unsure what happens when the history does not fit.

Claude Code 2.1.301 improved this switch. When a user moves to a model with a smaller context window and the conversation is too long for the new model, the previous model summarizes the conversation first.

The order matters for Yusuf: the summary comes from the model he is leaving, before the new one takes over. The step applies under that one condition, a conversation too long for the new model.